**Glossary: terms for reading effective organization settings in the Claude Compliance API**

**Linked organization.** An organization under your parent organization. The Get effective organization settings endpoint reports on one of these at a time.

**Baseline.** Your own documented statement of how controls should be set. The endpoint lets a compliance reviewer attest that retention windows, content redaction, single sign-on enforcement, the IP allowlist and session-duration controls match it. Administrator Console access is not needed.

**Configured value.** What an administrator last stored. The endpoint does not promise to return it.

**Effective value.** What is enforced, and what the endpoint does return. It can differ from the configured value because four adjustments are applied first:

1. Regulatory restrictions, such as HIPAA
2. Feature-availability rules
3. Defaults for the organization's type
4. Dependencies between features

**Response object.** The JSON body, whose `type` is `effective_organization_settings`. Its other top-level fields are `organization_id`, `settings` and `api_keys`, and the last two are lists.

**Setting row.** One item of `settings`, made of `name`, `type` and `value`:

```json
{"name": "content_redaction_enabled", "type": "boolean", "value": true}
```

**Row type.** The field that tells you the shape of `value`. Five are possible: `boolean`, `integer`, `string_list`, `provisioning_mode` and `data_retention`. Read it before you read `value`.

**Omitted row.** A setting absent from one organization's list because its administrators cannot change it. Either Anthropic policy controls the setting or it is not available to that organization. Absence means "not controllable here" and is never a way of saying "off".